The domain entry list of a Claude Tag Bundle shows its host allow and block rules, including those added in claude.ai. Some can be read-only entries, which the API can't update or delete. Hosts that credentials allow are left out of the list, so an audit also has to read the Bundle's credentials. The list comes from the Claude Tag API, in beta and available to Claude Enterprise organizations only.